Getting a transcript with word timestamps from a recording kept on Dropbox or Drive takes a pasted link and a short request to Claude. The user shares the link to the audio, asks for it to be transcribed with word timestamps, and Claude does the transcription. This works when the user has connected Speko, the voice AI plugin listed in the Claude marketplace.